**Routes in the MCP tunnel proxy config: dashes and a YAML list, like most gateways I've used?**

No dashes. In `config/mcp-proxy.yaml` for MCP tunnels on Claude Platform (research preview), `routes` is a flat map rather than a list. Each key is a subdomain of your tunnel domain, and each value is the URL of the upstream MCP server that should receive that traffic:

```yaml
routes:
  echo: http://hello-mcp:9000
```

This entry sends requests for the `echo` subdomain to the sample MCP server, which runs as the `hello-mcp` Docker Compose service on port 9000. To expose your own servers, replace that line or add more `subdomain: URL` lines beside it. Each server must be running and reachable at the address you list.